Official SDKs from Anthropic take over much of the routine work of integrating the Claude API. They handle authentication and request formatting, and they set the authentication, `anthropic-version` and `content-type` headers automatically. Requests and responses are type-safe. Retry logic and error handling are built in, streaming is supported, and request timeouts and connection management are included. One header stays manual: with a Developer API key scoped to the organization, the developer passes `anthropic-workspace-id`.